“do not belong to a permitted customer” is an error that a Google Cloud command can return while you link a project through Claude Platform's Verification Portal. It can also be worded “not in permitted organization”. Behind both is a domain-restricted sharing policy, which permits IAM grants only to members of your own organization. After the policy is changed, the change can need as long as 15 minutes to take effect.